**One query for tokens and spend across a group of organizations**

When several Claude organizations are linked as children under one parent, a single request can total their tokens or their cost. Each returned row is a sum over those children by default, with one silent exception: any child with HIPAA readiness enabled is skipped, and no field reports it. The feature is parent-level reporting in the Usage and Cost Analytics API (beta). It needs a `read:analytics` key created at the parent level and works on `GET /v1/organizations/analytics/usage` as well as `GET /v1/organizations/analytics/cost`.